**Does a vault refresh tokens automatically?**

Automatic refresh is available in a Claude Managed Agents vault (the beta store for credentials that Anthropic manages on a developer's behalf), and it belongs to one form of secret: OAuth. A developer who holds a fixed bearer token can store that as well, as a static token. OAuth with auto-refresh and static bearer tokens are the two forms of what the platform calls MCP credentials.